**Conditions to verify: model, thinking setting, organization**

Whether an async tools request to the Claude Messages API may require a tool call depends on two things, the model and the thinking setting. Where both permit it, the call that results might be the wait tool, so code should handle that case of forced tool use. The organization matters for a different feature: only Claude Enterprise organizations can use inference hooks. Adding or withdrawing a tool partway through, known as mid-conversation tool changes, is supported.